Setting up a GitBook documentation site and keeping it maintained involves several steps: working out a structure from the source content, scaffolding a monorepo in Git, configuring a GitHub or GitLab remote, and calling the GitBook API over REST or MCP. In the GitBook plugin listed in the Claude Marketplace, the skill that handles this whole sequence is configure-site.